The 3P updates guide in Anthropic's internal-comms skill (repository anthropics/skills) allows a 3P update, meaning a Progress, Plans, Problems report, to cover a team of any size, up to the entire company. Its rule is that the bigger the team, the less granular the items should be. For illustration, it suggests that a mobile team might report "shipped feature" or "fixed bugs," while a company might report "hired 20 new people" or "closed 10 new deals."